**Q: What's the "Break map"?**

It is a table in `PLAN.md` that Claude fills in during the baseline step of Anthropic's single-agent-loop-kit skill. A dropped handoff between agents is the commonest break, and the map covers eight others worth expecting: lost rule, shortcut, wrong pick, unwanted write, lost thread, unhappy path, cost creep and route drift. For each one Claude writes the tasks that would notice it, or "none". Only rows that apply need a task, so a system with no multi-turn domain needs no lost-thread task. Gaps should not be closed by grading the path, meaning which agent or tool ran, because such a check breaks at the next change.